**Q: Tool calls on my MCP server time out whenever it asks the user something and they take a while to reply. Why does their thinking time count against my request?**

Because the question is nested inside the original request. SEP-2260, the Model Context Protocol proposal created 2026-02-16, explains that when a server sends a request (elicitation for user input, for example) inside a client request, the parent request's duration grows to include the user's response time. Implementers MUST make sure transport timeouts, such as the HTTP request timeout, are sufficient for these human-in-the-loop delays. Those delays may be unbounded, so a limit sized only for the server's own processing can expire before the user replies. The SEP is preserved as finalized, and the current specification has the authoritative wording.